When reviewers confirm a violation in an Enterprise Frontier Safeguards (beta) Safety Case, their response file has to name between one and four categories, each appearing once. The values come from the categories that the Safety Case itself lists, such as `cyber`, and `other` covers a finding that none of them fits. A `determination` of `no_violation` takes no categories, so the list is empty or omitted. The field that carries these values is `policy_categories`.